Out of the box, Claude Code's sandbox proxy swaps real credentials in for masked ones only on TLS-terminated HTTPS requests. A trusted test network that speaks plain HTTP needs an opt-in, and the opt-in carries two risks: nothing verifies who the upstream server is, and the secret crosses the network unencrypted. Keep it disabled anywhere else. Only user settings (`~/.claude/settings.json`) or managed settings can hold the switch, a Boolean defaulting to `false` named `sandbox.credentials.allowPlaintextInject`.